# Lab exercise: turn text in memory into a Claude document block

**Goal.** Upload generated text with the Anthropic Rust SDK (in beta), reference it by ID, and watch the traffic in your terminal.

**Step 1: switch on logs.** The SDK writes its logs through the `tracing` crate. Seeing each request and response takes two things: a subscriber, which is the component that receives log events, and the `RUST_LOG` environment variable. Call `tracing_subscriber::fmt::init()` at startup, and run the program with `RUST_LOG=anthropic=debug`.

**Step 2: shorten the wait.** A request times out after 10 minutes by default, which is long for a lab. Setting `timeout()` on the builder changes the default for all requests from this client.

**Step 3: build the upload.** `Upload::from_bytes()` takes the content and a file name, and `content_type()` labels it.

**Step 4: send it and keep the ID.** `client.files().upload()` returns the file, and a message refers to that file by its `id` through a document block.

```rust
tracing_subscriber::fmt::init();

let client = ClientBuilder::from_env()
    .timeout(Duration::from_mins(1))
    .build()?;

let upload = Upload::from_bytes("Crabs walk sideways.", "notes.txt").content_type("text/plain");
let file = client.files().upload(upload).await?;
let document = DocumentBlockParam::from_file_id(&file.id);
```

**Variation A.** Upload a PDF from disk instead. `from_path()` is awaited before the content type is set, and the remaining lines stay the same:

```rust
let upload = Upload::from_path("report.pdf")
    .await?
    .content_type("application/pdf");
```

**Variation B.** Give one message request its own limit by chaining `timeout()` onto the call: `client.messages().create(params).timeout(Duration::from_secs(20)).await?`.